**Q: Frontmatter rules for a built skill in Anthropic's Small Business plugin? Which fields can I use?**

The plugin's skill authoring reference lists seven safe fields for the YAML block at the top of `SKILL.md`: `name`, `description`, `allowed-tools`, `license`, `metadata`, `compatibility` and `version`. Anything else risks the parser rejecting the skill.

```yaml
---
name: <matches the folder exactly — lowercase, hyphens, no underscores>
description: >
  <What it does, then when to trigger it. Third person. One paragraph.>
allowed-tools: Read, WebFetch
---
```

Two fields carry format rules. The `name` must match the skill's folder exactly, in lowercase with hyphens and no underscores. The `description` is a single paragraph in the third person that says what the skill does first and when to trigger it second.